Tomás buys software for a regional bank. Two models sit close together on a public leaderboard, and he wonders whether he should simply pick the one on top.

Anthropic's article "How to evaluate new models" cautions against deciding that way. It calls public benchmarks a useful starting place for understanding model capabilities, but says that at today's capability levels, benchmark margins alone can't tell the whole story, a point Anthropic also made when introducing Claude Opus 5.5. The article gives two reasons. Advanced models are starting to saturate many benchmarks, meaning they score near the top. And small gaps are sometimes due to infrastructure noise, not performance. Tomás can use the leaderboard as a first look, then do what the six teams in the article do: test the models against the work his own bank actually performs.